Profitability can be examined in Claude at the level of a product or of a whole account. Three listed tools carry the product prefix: `get_product_profit_and_loss_summary`, `get_product_profit_and_loss_breakdown` and `get_product_profit_and_loss_breakdown_series`. Four carry the account prefix: `get_account_profit_and_loss_summary`, `get_account_profit_and_loss_summary_series`, `get_account_profit_and_loss_breakdown` and `get_account_profit_and_loss_breakdown_series`. These seven profit-and-loss tools come from the Helium 10 plugin on the Claude marketplace, available to active Diamond plan accounts.